**Recipe: a dark "Continue with Claude" button that submits a POST**

Suppose the back-end route that starts sign-in with Claude accepts only a form submission. The standard Claude button is an `<a>` element, so it has to be replaced. This recipe applies to Claude Platform OAuth, a Beta Service that can change and might not be suitable for production use.

```html
<form method="post" action="/auth/claude">
  <button type="submit" class="claude-button claude-button-dark">
    <svg xmlns="http://www.w3.org/2000/svg" viewBox="0 0 24 24" width="20" height="20" aria-hidden="true">
      <path fill="#D97757" d="..."/>
    </svg>
    Continue with Claude
  </button>
</form>
```

The logo's path data is shortened to `...` here.

**The form and button.** The form's action is your route. The `<button type="submit">` holds the same logo and words that the link would hold, and the button's CSS styles it the same way.

**The dark class.** Placing `claude-button-dark` beside `claude-button` gives the dark version. It overrides four CSS variables: `--claude-button-fill`, `--claude-button-fill-hover`, `--claude-button-text` and `--claude-button-border`.

**The hidden logo.** Keep `aria-hidden="true"` on the SVG when you move it into the `<button>`. The words already name the logo, so it is hidden from screen readers.

**The policy change.** If your Content Security Policy has a `form-action` directive, add `https://auth.claude.com` to it, because your route redirects to that host.

**The focus check.** On `:focus-visible`, the button draws a 2-pixel outline set 2 pixels away from its edge, plus a 2-pixel ring around the button. The outline uses the text color and the ring uses the fill color, so both follow the dark values without any further CSS.